Before approving a rollout, Dmitri, a security engineer at a manufacturing company, was sketching his own diagram of where a desktop AI app sends data, working from packet captures and guesswork. He wanted the vendor's account of the design and the threats it considers.

Anthropic publishes that material on the Anthropic Trust Center at https://trust.anthropic.com. It holds security architecture, threat-model and data-flow documentation for Claude Desktop and for Claude Desktop on 3P, the third-party mode in which model inference is routed through a provider the organization configures. Dmitri can start his review from those documents rather than reconstructing the data flow himself. The same Trust Center also carries Anthropic's certifications and compliance reports.